**Rewriting the system prompt mid-session and getting a 400**

A developer updates the `system` prompt halfway through a Claude Fable 5.1 session, resends the history with its thinking blocks, and receives a 400 error. The cause is the API's prefix check, noted on September 1, 2026, which tests that everything before a thinking block is unchanged. Edits to `tools` or to an earlier message fail it too. The error applies to accounts new on or after August 31, 2026. For Claude Models on Google Cloud (Google managed) and Amazon Bedrock, the date that matters is when the account first used any Claude model there.